The internal-investigation skill in the employment-legal plugin of Anthropic's claude-for-legal GitHub repository says that if there is any doubt about whether privilege applies, the attorney should resolve it before investigation files are created. The reason it gives concerns later litigation: improperly labeled materials can create problems in discovery if privilege is later challenged.